**My dev container doesn't have Node on it. I assume I have to install Node.js myself before adding Anthropic's Claude Code feature, or it won't work?**

No, you can skip that step. The Claude Code CLI Dev Container Feature from the anthropics/devcontainer-features repository automatically depends on Node.js, and it installs Node.js if it is not already present. Node.js is a requirement of the feature, but the feature handles a missing installation itself. In a container without Node.js, you add the feature to `devcontainer.json` in the usual way:

```json
"features": {
    "ghcr.io/anthropics/devcontainer-features/claude-code:1.0": {}
}
```